# Impact memo: who is affected when the issuer moves to a tunnel hostname

**Proposal.** Our MCP server is reached from Claude Enterprise through an MCP tunnel. We propose split metadata, which means editing the authorization server's metadata and the MCP server's protected-resource document so that Claude's OAuth calls go to the tunnel hostname of the authorization server's route. Each group below should respond before any edit is made.

**Users of clients on our network.** Every client that reads either document will receive tunnel hostnames, which accept connections only from Claude. Claude Code on a member's computer, and any similar client, would lose the ability to sign in. If such clients exist, we drop this proposal and use the connector setting **Tunnel OAuth configuration**.

**Owners of other applications.** The `issuer` will become the route's tunnel hostname. Any application that validates `issuer` needs checking.

**MCP server maintainers.** If the authorization server writes `issuer` into its tokens, the MCP server has to accept the old value and the new one. `jwks_uri` and any introspection endpoint will remain on a hostname that the MCP server can reach.

**Identity team.** Look at the redirect after sign-in. An `iss` value there (RFC 9207) must equal the new `issuer` exactly, since Claude refuses the sign-in on a mismatch. A server that adds its own issuer to that redirect, as Keycloak does, calls for **Tunnel OAuth configuration** instead. While editing, leave `S256` in `code_challenge_methods_supported`.

**The organization's Owner.** If the current connector has **Tunnel OAuth configuration** turned on, it must be removed and added again with the setting off.

**Members.** In that last case, everyone has to connect again.